Reading what one team wrote about its use of Claude means filtering the feed of written answers by group, where each answer carries tags for group, surface, and date. That feed is part of the results page of a Claude survey, a beta feature on Enterprise plans. The page also charts multi-select questions as bars, divides responses between Cowork and chat, and gives the total count and response rate. Admins need not wait for the end date, since results build up during the live period.